An organization sets up a Claude Code self-hosted environment (public beta, Team and Enterprise) a single time, and it becomes selectable on every surface that supports self-hosting. Developers choose between it and Anthropic-hosted environments at the moment they start a cloud session, a session that runs off their own machine. The place where they make that choice, in the session-start UI, is the environment picker.